Conversion can fall in every single segment and still rise overall, if the mix has moved toward a segment that converts at a higher rate. An aggregate trend that flips direction when the data is broken into segments is called Simpson's Paradox. To guard against it, the statistical-analysis skill in the Data Analyst plugin (anthropics/knowledge-work-plugins) instructs Claude always to verify that a finding is true across the key segments as well as in the total.